**`limit` and `page` on List User Activity**

`limit` and `page` control pagination on the Claude API's List User Activity endpoint, which is open to Claude Enterprise organizations with a `read:analytics` API key. `limit` sets the number of results per page, from 1 to 1000, and defaults to 100. `page` is an opaque cursor, and its value comes from the `next_page` field of a previous response.

```http
GET /v1/organizations/analytics/users?date=2026-02-10&limit=500&page={next_page}
```